Opening a WebSocket to Zoom calls for two values: a subscription ID obtained from Marketplace and a valid Server-to-Server (S2S) OAuth token. Both are placed in the query string of an address on `ws.zoom.us`, under the names `subscriptionId` and `access_token`. The Zoom plugin's `connection.md` guide in anthropics/knowledge-work-plugins documents this under "Connection URL", and its `ZoomWebSocketClient` class builds the address this way:

```javascript
const wsUrl = `wss://ws.zoom.us/ws?subscriptionId=${this.subscriptionId}&access_token=${this.accessToken}`;
this.ws = new WebSocket(wsUrl);
```